**Effort level (Claude Code)**

The effort level is a Claude Code setting that controls adaptive reasoning, the mechanism that lets the model decide whether to think on each step and how much. Raising the effort produces more thinking tokens and deeper reasoning. Lowering it makes responses faster and cheaper. Effort is supported on Fable models, on Opus 4.6 and later, on Sonnet 4.6 and later, and on Haiku 5.5.